**Do requests need to be byte-identical across turns for thinking blocks to stay valid? A gateway in front of us pretty-prints JSON and inserts caching markers.**

Byte equality isn't required. The Claude API's prefix check, which models with preserved thinking such as Claude Sonnet 5.6 run to confirm that the content before a thinking block is unchanged, works on parsed JSON. Indentation, spacing between tokens and the order of object keys make no difference. `cache_control` markers are ignored too, since they indicate where to cache and aren't content that Claude reads.

Both of your gateway's habits are therefore safe. Still compare what it sends with what you sent, because a real edit to `system`, `tools`, or an earlier message does fail the check.